Before asking for a new company model, a portfolio manager named Daniel wants to know how much history and how many forecast years he will see across the page.

The templates in Task 2 (Financial Modeling) of the initiating-coverage skill show the answer in their header rows. The skill is in the equity-research plugin of Anthropic's financial-services repository. Its expense, income statement and cash flow templates all carry nine annual columns:

```
2021A   2022A   2023A   2024A   2025E   2026E   2027E   2028E   2029E
```

The first four columns, 2021A through 2024A, are actual years. The remaining five, 2025E through 2029E, are estimated years. Because the Sales & Marketing, G&A, income statement and cash flow templates share this header, Daniel can follow one year, such as 2026E, from an expense block to net income and on to ending cash.